A product manager at a furniture retailer wants three things: a panel for support agents inside Zoom, a help widget on the store's website, and support inside the company's phone app. His developer asks whether one toolkit covers them all.

The Contact Center runbook in the Zoom plugin of Anthropic's knowledge-work-plugins repository treats these as three separate integration paths:

- A Contact Center app inside the Zoom client uses Zoom Apps SDK APIs and events, such as `getEngagementContext` and `onEngagementStatusChange`.
- A website embed follows the Contact Center web SDK/campaign script path.
- A native mobile app uses the Android or iOS Contact Center SDK binaries and their service lifecycle.

Confirming the path is the runbook's first check, because it names the wrong path as the top source of confusion. The developer assigns each of the three requests to its own path before writing code.